A data analyst starts a very long job from a chat mention on Monday morning. It finishes Tuesday evening and no answer appears. That same week, an admin changes the app's secret, and several in-progress replies vanish too.

Both outcomes are expected in Anthropic's Slack × Claude Managed Agents bridge (`managed-agents/slack` in claude-quickstarts). The bridge signs each reply route, and the signed text includes an issued-at time. A route older than 24 hours is refused, so one whose delivery keeps failing does not stay live with no end. An agent run longer than that loses its reply. For such runs, the fix is to raise `MAX_AGE_SECONDS` in `src/route-signature.ts`.

The second loss comes from rotating `SLACK_SIGNING_SECRET`, from which the signing key is derived. Rotation invalidates the signatures of sessions still running, and their replies are dropped with a log line.